**`scan_unavailable` across a whole response**

`scan_unavailable` on every scanned plugin in a Plugins API response (Claude Enterprise) suggests that results might be unavailable. In that case a security job skips its `content_scan` tests for those plugins for the current run, and it does not count the reading as a scan change that would call for downloading a version again. The reading does merit a flag in two cases: when a plugin shows it while others do not, and when a plugin shows it in several runs in a row.